**Q: I remember having to publish a Claude artifact before it would save anything. Do I still need to do that?**

Only for legacy artifacts, which are the ones made in a chat before September 16, 2026. In a legacy artifact, storage works only after you publish. While you're building and testing an unpublished one, storage operations won't succeed, so a failed save at that stage is expected.

New artifacts work differently: they don't need to be published to store data. Legacy artifacts keep working and can still be published and shared, though you can't make new ones. Storing data in artifacts is available on Pro, Max, Ultra, Team, and Enterprise plans, on Claude on the web and Claude Desktop.